Hannah inherited a university lab's machines and has no record of how her predecessor delivered the Claude Code policy. Running `/status` in the Claude Code CLI, in a terminal, tells her. When organization-deployed (managed) settings are in effect, the `Setting sources` line reads `Enterprise managed settings`, followed by the selected source in parentheses:

* `(remote)`: server-managed settings from claude.ai or a gateway
* `(plist)` or `(HKLM)`: an MDM (device management) or OS policy
* `(file)`: `managed-settings.json`
* `(drop-ins)`: the drop-in directory
* `(file + drop-ins)`: both of those
* `(HKCU)`: the registry fallback that users can write to
* `(parent process)`: an embedding host, meaning an application that launched Claude Code
* `(helper)`: a `policyHelper`, a program that computes the settings, configured by the selected MDM or file source

Seeing `(plist)`, Hannah knows to look for an MDM or OS policy instead of a JSON file.